Agreeing on what to order and agreeing to send the order are separate choices for a business owner. A purchase order spends money, and an email to a vendor spends goodwill, so each waits for the owner's yes. An approved buy list does not supply that yes; the rule is "Two gates, two decisions." These instructions to Claude come from restock, the reordering skill in the Small Business plugin by Anthropic.